**Q: Malformed address in a Tres wallet upload. Does it block that row until I deal with it?**

Yes. The tres-wallets-upload skill in the TRES Finance plugin for Claude Code shows a preview of your wallets before anything is created in Tres Finance. A wallet whose address format is invalid is to be marked as an error in that preview. The skill gives you two ways to clear it, fixing the row or removing it, and you must do one of them before the upload. This is stricter than the treatment of a wallet that already exists in Tres, which only gets a warning and proceeds.